The brand kit in Orshot holds a user's colors, fonts, images, videos and audio. Through the Orshot connector, listed in the Claude marketplace, Claude draws on this kit to keep everything it produces on brand. Alongside the user's own brand assets, the connector lets Claude pull free stock photos and video straight into the designs it is working on.